**I've got Claude generating little context blurbs for my chunks. Do I index the blurb on its own, or only put it in the vector store?**

Neither. In contextual retrieval, the snippet that Claude generates is joined to the original chunk, and the combined text is called a "contextualized chunk". That merged text is the unit you index. It goes into your vector index and also into your BM25 index, so the two indexes hold the same enriched version of each chunk. For instance, a chunk headed "Section 1: Software Engineering" would be stored together with Claude's note about where that section sits in the overall report, as one entry.